While reviewing a colleague's pull request, a team lead at a logistics firm notices that the compiler's type checking has been silenced in several places, and that the functions which wait on network calls never declare what they hand back. He wants a written rule to point to.

The code is an MCP (Model Context Protocol) server on v1 of `@modelcontextprotocol/sdk`, and Anthropic's mcp-builder skill, in the anthropics/skills repository, has a Node/TypeScript guide for such projects. Two lines of its quality checklist cover his concerns. One reads "No use of `any` type - use `unknown` or proper types instead". The other requires every async function to carry an explicit `Promise<T>` return type. He asks his colleague to replace each `any` with `unknown` or a real type and to annotate each async function. The guide covers v1 only; new servers are directed to a v2 guide.